`Marketplace file not found at <path>/.claude-plugin/marketplace.json` tells you that Claude Code cloned or downloaded a plugin marketplace and then found no `marketplace.json` at the expected path inside it. The add command shows it as `Failed to add marketplace: Marketplace file not found at ...`. By default the file belongs at `.claude-plugin/marketplace.json` in the repository root. An owner fixes the error by placing the file there and re-adding the marketplace. Anyone adding a marketplace hosted by someone else should ask its owner for the exact source they publish.